**What Claude's self-serve HIPAA flow consists of**

Claude's self-serve HIPAA flow is a single sequence with three parts, carried out by an eligible admin. The admin reviews and accepts the Business Associate Agreement (BAA), downloads the implementation guide, and enables the HIPAA configuration. The last part is permanent: after the HIPAA configuration has been enabled for a Claude organization, it can't be turned off.